Volunteers in a regional bird count send in sightings however they like: old spreadsheets, exports from phone apps, photos of birds and typed field notes. The survey app's developer is building a converter that forces everything into CSV before Claude analyzes it.

Much of that conversion can be skipped, because the Claude API's code execution tool (`code_execution_20260120`) accepts uploads in three categories:

- **Data:** CSV, Excel (.xlsx or .xls), JSON and XML
- **Images:** JPEG, PNG, GIF and WebP
- **Text:** .txt, .md, .py, .js and similar

An old .xls tally sheet, a JSON export, a WebP photo of a heron and a Markdown note all fit as they are. Claude then processes them by running Python 3.11 in a sandboxed container on Anthropic's infrastructure. The developer can limit the converter to formats that fall outside these categories.